**Channel only**, a value of Claude Tag's **How should Claude work in channels with guests** setting, also reaches conversations that began before the first guest joined the Slack channel. Such a conversation doesn't keep its full access. The next message from a workspace member in that thread starts the conversation over with channel-only access. A guest who writes in the thread before any member does gets the same notice as under **Restrict**. These rules hold where the **New** Claude Tag version answers.